"Where do its answers come from?" asks a knowledge management lawyer who has spent years building her firm's library of precedents. She does not want a tool that ignores that library and produces generic text detached from how the firm works.

Harvey's listing on the Claude Marketplace addresses this question directly. According to the listing, Harvey, which is powered by Claude, gives a team a direct path to handling complex legal workflows with purpose-built AI. It then states: "Everything stays grounded in your firm's documents, precedents, and trusted legal sources." So the listing names three bases for Harvey's work, and two of them are the firm's own material. Its feature descriptions follow the same pattern: drafting draws from the firm's precedents, and contract review runs against the firm's playbook.